Customers of an online bike shop often paste links into the chat, and Farida, who maintains the shop's agent, would rather it did not open them.

The agent is a Managed Agents agent on Amazon Bedrock, configured through `anthropic_beta_bedrock_agent` in the Anthropic Terraform provider. In the `web_fetch` config, `url_sources.user_input` sets whether URLs in the text of user messages may be fetched. It offers just two options: `all`, which is the default, and `none`.

```terraform
web_fetch = {
  url_sources = {
    user_input = { none = {} }
  }
}
```

The choice is narrower than for `server_tool_results`, the neighbouring attribute that covers URLs from `web_search` and `web_fetch` results. That one accepts `all` and `none` and also `only` and `except` lists of tools. No such lists exist for `user_input`, so Farida picks `none`.